**The limit and stop controls of Claude Managed Agents**

The limit and stop controls in Claude Managed Agents (beta) come in six kinds. A session budget caps one session's spend, and a deployment budget applies the same cap to each session a deployment starts. The `user.interrupt` event halts the model response. A session can be archived or deleted, a deployment can be paused or archived, and a vault or credential can be archived or deleted. The security guidance recommends giving every session a budget at creation and settling how an agent will be stopped before the need arises.